A platform engineer collects telemetry from her company's Claude Desktop installs. While she debugs a flaky internal tool, she wants to choose which kinds of conversation content the export captures. The managed configuration key for this is `otlpContentCapture`, which Claude Desktop v1.15962.0 (2026-06-25) added. Its type is `enum[]`, so it holds a list of content capture categories.

Five values exist: `userPrompts`, `assistantResponses`, `toolDetails`, `toolContent` and `rawApiBodies`. Through MDM (device management by plist or registry), she uses the flat key name. In a local file or a bootstrap remote configuration, the same setting is the JSON array `otlp.contentCapture`. For her tool problem she lists the two tool categories:

```json
{
  "otlp": {
    "contentCapture": ["toolDetails", "toolContent"]
  }
}
```

The installs need v1.15962.0 or later, since the key first shipped in that release.